**Q: What turns AR aging red in the business pulse?**

Either of two conditions does it. AR aging sorts accounts receivable by how long invoices have been past due, and the business-pulse skill in Anthropic's Small Business plugin marks it red by default when any invoice is 60+ days past due, or when the total in the 61+ day bucket exceeds 10% of AR. It shows yellow when any invoice is 31–60 days past due. Green means no invoice is past 31 days. One very late invoice is therefore enough for red, whatever the rest of the ledger looks like.